**`Write` tool in the TypeScript Agent SDK**

`Write` writes a file to the local filesystem. If a file already exists at the given path, `Write` overwrites it. The tool's input type is `FileWriteInput`, which has exactly two fields, `file_path` and `content`. Both are strings and both are required; the type has no optional fields.

```typescript
type FileWriteInput = {
  file_path: string;
  content: string;
};
```